A developer at a furniture maker has Claude entering cut lists into desktop software. She has moved the integration to `computer_toolset_20260801`, the computer use toolset on the Claude API, and is now revising what her program sends back after each click or capture. Her old reply code predates the toolset, and she would also like to attach some richer kind of content describing the window.

Two rules apply to every `tool_result` that answers a member call, meaning a call to one of the toolset's 17 tools such as `screenshot`, `left_click` or `type`. First, the result must include `"toolset_name": "computer"`, repeating the value found on Claude's `tool_use` block. Second, the result's content may consist only of `text` and `image` blocks. A window description can therefore go back as text and a capture as an image, while other content types are not allowed.